**The scratch directory in Chat (Claude Desktop on 3P)**

The scratch directory is a working directory that belongs to a single Chat conversation in Claude Desktop on third-party (3P), and every conversation has its own. Claude can create files there and edit them, including documents, data files and HTML artifacts. It can then offer those files to the user, who can download or preview them.